A new page for `docs/community/` that establishes no policy does not go through a Process SEP; it needs agreement within the working group and then sign-off from Core Maintainers. The MCP (Model Context Protocol) Governance Working Group follows this consensus-then-approval path for edits to Code of Conduct text and for charter amendments too. Any expansion of what the group covers is subject to Core Maintainer approval as well.